A 400 error in response to a `user.message` can mean that the Claude Managed Agents session has reached its spending budget. User messages normally queue on the server, but a session at the cap rejects anything that begins new work, and the error names what is still allowed. Tool confirmations, tool results, custom tool results and interrupts get through: `user.tool_confirmation`, `user.tool_result`, `user.custom_tool_result` and `user.interrupt`. Together these are called settle events.